**Q: Our designers built everything in claude.ai/design, and we figured it would stay around. Do I need to do anything as an admin?**

Yes. Standalone Claude Design, the version at claude.ai/design, is closing for Team and Enterprise plans. Before it does, open **Organization settings > Artifacts** and confirm that two settings are on: **Artifacts** and **Design systems**. Having both on lets your users migrate their design systems out of the standalone tool.

Enterprise admins should check this with particular care, because **Design systems** is off by default on Enterprise plans. Unless someone in your organization has already enabled it, you will need to turn it on there so that migration can happen before the close.